**Q: My MCP tools currently just say that something went wrong. My hunch is that an error message should also tell the caller what to try next. Is that the recommended approach?**

Yes. According to the best practices reference in the mcp-builder skill of the anthropics/skills repository, error messages from an MCP server should be helpful and specific, and they should include suggested next steps. Its example message ends with "Try using filter='active_only' to reduce results." There is a limit on how specific to be: the message should not expose internal implementation details. The same guidance adds a task beyond the wording of the message, which is to clean up resources properly when an error occurs.